An application built on the Claude API does not have to wait for a finished answer before showing something. It can receive partial output while generation continues, refresh the interface as text comes in, and run other work at the same time. Because people watch the reply appear live, perceived responsiveness can improve significantly. The feature that enables this is streaming.